**Q: When does Anthropic's close-management skill have us run a first trial balance, and what else is scheduled for that day?**

The preliminary trial balance and income statement are run on Close Day 3 (T+3), counting from T+1, the first business day after month-end. That timing comes from the month-end checklist in the close-management skill, part of the finance plugin in Anthropic's knowledge-work-plugins repository. The same day, the team completes all balance sheet reconciliations and posts any adjusting journal entries identified during reconciliation. It completes the intercompany reconciliation and elimination entries. It also performs preliminary flux analysis, another name for variance analysis, on the income statement, and investigates and resolves material variances.